A screenwriting assistant holds conversations that last for hours, and its developer wrote a helper that deletes everything older than thirty messages. One day the helper is about to remove a request for a full-script continuity check that was started early on and hasn't finished.

When that check uses async tools on the Claude API (a running result first, late results afterward, on a model that supports the feature), pruning has two limits:

* While the call is running, `messages` must contain the call together with all of its results.
* Once the call has ended, the call and its first result must remain for as long as any later result of that call is still in `messages`.

The helper therefore has to track each async call by its `tool_use_id`. It leaves a running call untouched, and it never removes an ended call's `tool_use` block or first result while keeping a later result.